The `banner` key in Claude Desktop on 3P (since 1.7196.0) has four content attributes, which apply once `enabled` is true. `text` is a single line with a maximum of 200 characters, truncated on overflow. `linkUrl` is an optional HTTPS URL that makes the text a link. `backgroundColor` (default #F5F5F5) and `textColor` (default #000000) take six-digit hex values in #RRGGBB form; both are applied exactly as configured and are not theme-adapted.

```json
{
  "banner": {
    "enabled": true,
    "text": "Read the rollout notes",
    "linkUrl": "https://example.com/notes",
    "backgroundColor": "#F5F5F5",
    "textColor": "#000000"
  }
}
```